**My tool functions all pass their unit tests, and one demo prompt worked end to end. What's left to check before shipping a Claude API tool-use integration?**

Test the tool interactions themselves. Unit tests show that your functions work, but they don't show whether Claude uses those functions correctly, and that needs verifying across a variety of scenarios. One successful prompt covers a single case.

For a `get_weather` tool, you might try a plain weather question, a request for a particular temperature unit, a message unrelated to weather, and a run where the tool returns an error message. Each time, look at whether Claude called the tool and which inputs it supplied. If the choice is wrong, review the tool's description, which Claude leans on heavily to understand when and how to use it.